The plant controller has updated the hourly cost of downtime, but an older setup file still carries last year's value. She asks which one the morning report will use, and where it gets the plant's time zone.

Two flags of `pulse_compute.py`, the engine of the morning-plant-pulse skill in Anthropic's Claude for Manufacturing plugin, settle this. `--rates` points to the `## Plant rates` file at `rates_path`, and its downtime cost per hour wins over a value left in an older profile. `--profile` points to any file holding the `## Plant context` block: `profile_path` from `plant_setup.py find` or, for an older profile, the memory file or a `plant-context.md` in the drop.

```
python3 -I ../scripts/pulse_compute.py --exports exports --out pulse-output \
  --profile <profile_path> --rates <rates_path>
```

With no profile, the time zone and the day start are assumed and listed in `context.assumptions`.